To have Claude work from real context instead of guessing, a Claude Cowork user gives it access to the places that hold their actual work, such as Drive, email and Slack. Anthropic lists this step among the things viewers learn in a one-hour session that requires no prerequisites and no setup. That session is the on-demand webinar "Claude Cowork in an Hour: Where do I start?"